**Worked example: cleaning a spreadsheet with Claude Cowork**

Suppose you were about to tidy a messy spreadsheet yourself and have just set up Claude Cowork in the Claude desktop app. Anthropic's Claude Cowork product guide suggests this as a starter task: give Claude Cowork the spreadsheet and ask it to clean the columns and produce a chart. The guide's other two starters are a one-page brief from a folder of PDFs and a status update drafted from last week's messages in one Slack channel.

**The request.** You ask for cleaned columns and a chart. If this is the first time you have asked Claude Cowork to work with files, you are prompted to connect a folder, since it sees no files until you explicitly do so. More folders can be connected later.

**The work.** Claude walks through what it is doing at each step and surfaces its reasoning, so you can follow along. If you see it heading in the wrong direction on the columns, you can jump in mid-task and course-correct.

**The wait.** Tasks can run for a while, depending on complexity. The guide says you can monitor a task if you want, or close the window and come back when Claude is done.

**Why a real spreadsheet.** The guide says, "Don't start with a toy prompt." Its reasoning is that one real task teaches you more about Claude Cowork's strengths, weaknesses, and the context it needs than ten demos do.